**Planning memo: budgeting the move off Claude Opus 4.7**

**To:** Platform engineering and finance
**Subject:** Timeline and cost effects of adopting Claude Opus 5.6

**Background.** Our Claude API traffic goes to `claude-opus-4-7`. Claude Opus 4.7 was released on April 16, 2026 and is now a legacy model. It remains available, and developers are advised to consider Claude Opus 5.6, the current Opus model.

**Timeline.** The status of Claude Opus 4.7 is Active (legacy). It will not be retired before April 16, 2027, so we plan to finish the migration ahead of that date.

**What stays the same.** Both models offer a 1M-token context window and 128K max output on the synchronous Messages API.

**What changes.**

| | Claude Opus 4.7 | Claude Opus 5.6 |
| :--- | :--- | :--- |
| Input / output per million tokens | $5 / $25 | $4 / $20 |
| Thinking | Adaptive | Adaptive (always on) |
| Default effort | `high` | `medium` |
| Reliable knowledge cutoff | January 2026 | October 2026 |

Adaptive thinking means that the model decides how much to think, steered by the effort parameter. Calls that leave effort unset will move from `high` to `medium`, so engineering should evaluate them.

**Spreadsheet correction.** Our forecast prices every prompt cache read at 10% of base input. That is right for Claude Opus 4.7 but wrong for the target. Claude Opus 5.6 reads cost 5% of base input, as do reads on Claude Opus 5.5, Claude Sonnet 5.6 and Claude Sonnet 5.5. For Claude Opus 5.6 that is $0.20 per million tokens. Claude Fable 5.2, Claude Fable 5.1, Claude Mythos 5.2 and Claude Mythos 5.1 use 2.5%. The forecast needs a per-model rate.